**Chat starts fine in our Zoom Contact Center iOS build, but coming back to rejoin or resume fails. I assumed the `entryId` must be wrong. Is that the usual suspect?**

Not for this symptom, going by the decision tree in the Contact Center iOS runbook of the partner-built Zoom plugin (anthropics/knowledge-work-plugins). It ties an invalid `entryId` or `apiKey` to a UI that does not open. A failing rejoin or resume is traced elsewhere: to lifecycle callbacks, or to a mismatch in the deep-link/scheme configuration. Check that your app forwards its lifecycle callbacks, which the runbook asks of iOS integrations, and then review the deep-link and scheme settings for a mismatch.